**Structured extraction from clinical notes: the clinical-note-extract skill**

Anthropic's Claude for Healthcare plugin, published in the GitHub repository anthropics/healthcare, includes a skill called clinical-note-extract. It turns clinical notes into structured data with two properties: span-level provenance, meaning each value is tied to the exact words it came from, and null-safety, meaning a missing value is reported as missing. The plugin is experimental. It is not validated for clinical use, is not a medical device, and should not drive patient-care or coverage decisions without qualified human review.

The input is one or more notes and a schema, which lists the variables to extract. The output is one record per note. Within a record, every field carries its value and its span, the verbatim text of the note that supports the value. When a note does not contain a value, the field holds an explicit null together with a reason, never a guess.

Findings carry one more layer, called assertion, which says how the note regards the finding. The skill follows the ConText/ShARe model and records assertion on three independent axes:

- `presence`: present, absent or possible
- `temporality`: current, historical or hypothetical
- `experiencer`: patient, family_member or other

Because the axes are independent, whether a finding exists, when it applies and whom it concerns are answered separately.

The skill's README describes it as an extraction primitive, a building block beneath other work. It names five uses that sit on top of it: care-gap detection, adverse-event surveillance, trial-eligibility screening, prior-auth evidence assembly and registry abstraction.